Something between Claude Code and Amazon Bedrock, such as a corporate proxy, is the typical source of a 401 on a Bedrock request. Token expiry is not the usual explanation, because Bedrock signals an expired security token with a 403. Claude Code accounts for this by keeping Bedrock's 401 out of the `AWS credentials expired or invalid` category and reporting it as `AWS authentication failed`, the same message it uses for AWS 403 responses.